**Q: Total newcomer here. Do I have to apply or get approved before I count as a contributor to MCP?**

No application exists for that level. In the Model Context Protocol project, a Contributor is simply anyone who has contributed in any form: filing issues, sending pull requests, joining group discussion, writing documentation, or helping other people. The role has no formal requirements and no minimum time. It also grants no special access, but issues and group meetings are open to everyone, so you can take part in those right away. Pull requests are the one thing that varies. On the specification repository they are opened by Members (established contributors with GitHub organization membership), and other repositories set their own rules.